The year-end 1099 example in the tax-season-organizer skill (Anthropic's Small Business plugin) cross-references QuickBooks vendors against PayPal recipients so that one person's payments add up to one total. In the sample data, the PayPal address jenna.torres@email.com is matched to the QuickBooks vendor Jenna Torres, combining USD 8,400 and USD 1,200 into USD 9,600, with the note "Same person — email match." Payees who appear only in PayPal are listed too, such as Northwind Design at USD 2,100, which is not in QuickBooks.